`model_id` is the path parameter of the Claude API's beta Get a Model endpoint. Its type is string, and it tells the endpoint which model to retrieve. Two kinds of value are accepted: a model identifier or a model alias. The value goes directly into the URL, replacing the placeholder in this route:

```
GET /v1/models/{model_id}
```

No other path parameter is listed for the endpoint.